**Remote session transcripts in the Claude Compliance API**

The Claude Compliance API includes an endpoint titled "Retrieve remote session messages". It returns the transcript of one remote session, and the caller picks the session by placing its identifier in the request path:

```
GET /v1/compliance/apps/sessions/remote/{claude_remote_session_id}/messages
```

The path parameter `claude_remote_session_id` names the remote session whose transcript comes back. One call concerns one session.

A transcript from this endpoint covers the prompts that the user sent, the responses that the assistant gave, and the tool calls along with their results. Two kinds of material are left out: thinking blocks and images. A reader of the transcript can therefore follow the prompts, replies and tool activity of a session, but will find neither thinking blocks nor images in it.

The object that describes the data is `MessageListResponse`, which stands for a single entry in a remote session transcript. Its `content` is a discriminated union, meaning that each block is one of a fixed set of distinguishable kinds. There are four kinds:

- `text`
- `tool_use`
- `tool_result`
- `control`

The list has no thinking kind and no image kind, which matches the rule that thinking blocks and images are not part of the transcript. Code that reads `content` needs to handle these four block kinds, including `control`.